The owner of a small bicycle shop is setting up a parts-lookup agent with help from a freelance developer, who works entirely in the web interface. He finds where to list supplier sites, but sees no field for the shop's country or for limiting long pages.

In the Console, the Claude Managed Agents agent form has allow-list and block-list controls for the `web_search` and `web_fetch` tools. The other two web settings are set in the agent's **Raw** view: `user_location`, an approximate location for `web_search`, and `max_content_tokens`, a cap on fetched text for `web_fetch` (binary content such as PDFs is not capped). He opens Raw and edits the `configs` of `agent_toolset_20260401`:

```json
"configs": [
  {
    "type": "web_search",
    "name": "web_search",
    "enabled": true,
    "user_location": { "type": "approximate", "country": "US" }
  },
  {
    "type": "web_fetch",
    "name": "web_fetch",
    "enabled": true,
    "max_content_tokens": 50000
  }
]
```